**Q: My first call to Claude Models on Google Cloud (Anthropic managed) went through, yet the Usage page in the Claude Console is empty. I thought usage showed up instantly. Is my setup wrong?**

An empty Usage page right after a first call doesn't by itself point to a setup mistake. Usage reporting isn't always immediate: with Claude Models on Google Cloud (Anthropic managed), the data can take a few minutes to show up in the Claude Console.

Give it those few minutes and then look at the Usage page again. To get back to it, open the Claude page in the Google Cloud console and click **Open Claude Console**.